The file behind `ANTHROPIC_IDENTITY_TOKEN_FILE` is read more than once: under Workload Identity Federation, the Anthropic SDK goes back to it at each refresh of the Anthropic access token. A GitHub Actions job that outlasts the Anthropic token's lifetime should keep the contents current, either by rerunning the OIDC fetch step periodically or by wrapping that step in a background loop. The command to repeat is:

```bash
curl -sS -H "Authorization: Bearer $ACTIONS_ID_TOKEN_REQUEST_TOKEN" \
  "$ACTIONS_ID_TOKEN_REQUEST_URL&audience=https://api.anthropic.com" \
  | jq -r .value > "$ANTHROPIC_IDENTITY_TOKEN_FILE"
```